**What tools the Embat plugin adds**

Tomás, an IT analyst at a hotel group, keeps an inventory of every add-on that the finance team connects to Claude. For each one he records the exact names of the tools it provides. The treasury team wants to connect Embat, and he expects to fill in a long list, perhaps one entry for cash, another for debt, and another for payments.

His entry needs only one line. The Embat plugin's page in the Claude marketplace shows a single item under "Tools":

```
ask_tellme
```

No other tool is listed, although the plugin's description covers questions about cash, debt, treasury forecasts, accounting, PSP reconciliations, payments, and intercompany positions. The tool's name contains TellMe, which the Embat listing describes as read-only and as inheriting the user's existing permissions. Tomás records ask_tellme as the Embat plugin's one listed tool.